`docker compose down` and `docker compose up --build -d` together cancel a Docker Compose restore of self-hosted Claude Managed Agents and bring the new release back. Each command has its own directory:

```bash
# In the old Compose directory
docker compose down

# In the new Compose directory
docker compose up --build -d
```

This exit is available until the databases are swapped, which is the step that gives the restored database the current database's name.